**Q: With more than one tool in my Claude agent, what's a tidy way to call the right Python code? And what if the name matches nothing?**

Route everything through one dispatcher. Each `tool_use` block in a Claude API response carries the tool's `name` and its structured `input`. Pass both to a function that branches on the name and falls back to an error dict for anything unrecognized:

```python
def run_tool(name, tool_input):
    if name == "create_calendar_event":
        return {
            "event_id": "evt_123",
            "status": "created",
            "title": tool_input["title"],
        }
    if name == "list_calendar_events":
        return {
            "events": [{"title": "Existing meeting", "start": "14:00", "end": "15:00"}]
        }
    return {"error": f"Unknown tool: {name}"}
```

The values here are hardcoded stand-ins for real calendar calls. Your loop invokes it as `run_tool(block.name, block.input)` with the Anthropic Python SDK.